After a Wi-Fi hiccup, a warehouse's shift-handover assistant stops showing replies word by word. The developer's first connection to the Claude Managed Agents session asked for incremental text, but the reconnect code opens a plain stream and assumes the session remembered the setting.

Live previews, the `event_start` and `event_delta` events sent during generation, are enabled per stream connection, not per session. Every stream request needs the `event_deltas[]` query parameter, repeated once for each event type to preview:

```text
GET /v1/sessions/{id}/events/stream?event_deltas[]=agent.message&event_deltas[]=agent.thinking
```

The Python SDK takes a list, and the reconnect path must pass it again:

```python
stream = client.beta.sessions.events.stream(
    session_id=session.id,
    event_deltas=["agent.message"],
)
```

Deltas missed during the drop are not replayed, and a connection opened after a model request started receives no deltas for that in-flight event.